**Empty or oversized lists in a Claude Tag domain request**

An empty list, a list of 101 items, or a path pattern longer than 1,024 bytes causes the Claude Tag API to answer `400` without any error code. When a request for a Bundle's allow or block rule fails this way, sizes are worth checking: every list needs between 1 and 100 items, and every path pattern between 1 and 1,024 bytes. These bounds cover the domain entry's `match` object, including `path_patterns`, in this beta API for Claude Enterprise organizations only.